Rosa runs a small bakery and spends Sunday evenings copying bank lines into a chat window, asking Claude which expense category each belongs in, and then retyping the answers into QuickBooks by hand. She wants the sorting to happen where her books already live.

Intuit QuickBooks in Claude covers this. It is a plugin, an add-on installed in Claude, that works on QuickBooks directly from the conversation. Through it, Rosa can categorize transactions, reconcile accounts, and manage bills without carrying text back and forth between two windows. The plugin is offered in the United States on every Claude plan, on web and desktop, and some of its features depend on her QuickBooks plan. Rosa adds it from Plugins at claude.ai/plugins, signs in with her Intuit account the first time she uses it, and then asks Claude to categorize the week's transactions.